One extra directory level separates the new Compose files from where they used to be, for anyone upgrading self-hosted Claude Managed Agents on Docker Compose from 0.15.0 or an earlier release. If you added Compose files of your own, their relative paths have to climb a level, so `./bin` is written `../bin`. References to the server's service need updating too: `cma-server` replaces `cma-onprem`. The directory that now holds the Compose files is named `compose`.